An outcome in Claude Managed Agents (beta) is a description of finished work plus a rubric that a separate grader scores against. It always reaches the session as a `user.define_outcome` event. The create call has no parameter for it, so `outcome`, `rubric` and `description` stay off `sessions.create()`. The usual sequence is to create a normal session and then send the event with `client.beta.sessions.events.send` (Python SDK). A single `user.define_outcome` may also ride in the session's `initial_events` array to save a round trip, but it remains an event that follows the same rules.